**My MCP server declares `listChanged` for prompts, so every client should hear about new prompts automatically, right?**

Not automatically. In Model Context Protocol (MCP) version 2026-07-28, change notifications are an optional flow that the client starts. The client sends `subscriptions/listen` with `promptsListChanged: true`, and the server replies with `notifications/subscriptions/acknowledged`. When the available prompts later change, a server that declared `listChanged` should send `notifications/prompts/list_changed` to clients that opened such a stream:

```json
{
  "jsonrpc": "2.0",
  "method": "notifications/prompts/list_changed",
  "params": {
    "_meta": {
      "io.modelcontextprotocol/subscriptionId": "listen-1"
    }
  }
}
```

To learn what the prompts are now, the client calls `prompts/list` again, and the server responds with the updated prompts.